**Cache rewrites that did not repeat**

A top-level effort change rewrote most of the prompt cache in Anthropic's October 20, 2026 Messages API test, but the next request read the new prefix, meaning the newly cached leading content. Adding 25 tokens to the end of the system prompt followed that pattern, and the request after a mid-conversation system message also read the new prefix. A new status line at the front of the system prompt wrote everything again. Claude Fable 5.1, Claude Opus 5.5, Claude Sonnet 5.5, and Claude Haiku 5.5 were tested.